Remediation of exploited flaws became both less complete and slower in 2025. The share of CISA Known Exploited Vulnerabilities that organizations fully fixed in their own environments fell from 38% the previous year to 26%, while the median time to reach full resolution climbed to 43 days from 32. These numbers come from Verizon's Data Breach Investigations Report, and Michael Moore, Anthropic's Cybersecurity Lead, quoted them in his December 18, 2026 article "Seven security projects for defenders to start now."